**Stuck at `Checking for updates`, or a blank System diagnostics section**

Three symptoms in older Claude Code releases had one cause. The updater froze immediately after the line `Checking for updates`, the doctor command froze without any output, and `/status` showed an empty System diagnostics section. On versions earlier than v2.1.214, this happened when a path that Claude Code expects to be a shell configuration file, for example `~/.bashrc`, `~/.zshrc`, or `~/.config/fish/config.fish`, was a directory instead. The commands affected were `claude update` and `claude doctor`, which scan those paths for an outdated `claude` alias.